Creating, reading, changing and listing Managed Agents agents from Rust is done on the beta side of the Anthropic Rust SDK. A new agent is made with `POST /v1/agents` through `create(AgentCreateParams)`. An existing one is read with `GET /v1/agents/{agent_id}` through `retrieve(AgentRetrieveParams)` and changed with `POST /v1/agents/{agent_id}` through `update(AgentUpdateParams)`. Those three calls yield `BetaManagedAgentsAgent`. For a page of agents, `list(AgentListParams)` sends `GET /v1/agents` and yields `Page<BetaManagedAgentsAgent>`. All four methods belong to `client.beta().agents()`.

```rust
// params is an AgentCreateParams
client.beta().agents().create(params).await
```